The `rtms_started` webhook opens every Zoom RTMS connection, according to the RTMS connection reference in the Zoom Plugin for Claude. It comes in three forms: `meeting.rtms_started`, `webinar.rtms_started` and `session.rtms_started`. From its payload the app extracts `server_urls`, the stream ID and either `meeting_uuid` or `session_id`. With those values it generates an HMAC-SHA256 signature and then connects to the signaling WebSocket, the socket on which the RTMS handshake begins.